# Decision Guide: What to Keep After Running `init_skill.py`

The skill-creator guide in the plugin-dev plugin (anthropics/claude-plugins-official) generates a new skill for Claude with this command:

```bash
scripts/init_skill.py <skill-name> --path <output-directory>
```

Running it produces the skill directory at the given path, a SKILL.md template with proper frontmatter and TODO placeholders, and three example directories, `scripts/`, `references/` and `assets/`, each with example files. The questions below settle what happens to that material.

**Does the task need the same starting files every time?** Store them in `assets/`, which holds files used in output. The guide's case is `frontend-webapp-builder`: a request like "Build me a todo app" needs the same boilerplate HTML/React each time, so an `assets/hello-world/` template holds those project files.

**Does the task need the same knowledge rediscovered every time?** Store it in `references/`, which holds documentation loaded as needed. The guide's case is `big-query`: a question like "How many users have logged in today?" means re-discovering BigQuery table schemas and relationships, so `references/schema.md` documents the schemas.

**Does the material have to come from the user?** Ask for it. A `brand-guidelines` skill may depend on the user for brand assets or templates to place in `assets/`, or for documentation to place in `references/`.

**Is a generated example file or directory unneeded?** Delete it. The examples exist to demonstrate structure, and the guide notes that most skills won't need all of them.

When the editing step begins, these reusable resources are implemented first.